**We've pinned our Claude Code models on Amazon Bedrock, and I'd rather my developers didn't see old versions when they switch models. Is tidying that list possible?**

Yes. Once you've pinned model versions for Claude Code on Amazon Bedrock, you can also hide older versions from the `/model` picker, the list your developers choose a model from.

Think of it as a follow-up to pinning. The pin comes from setting the `ANTHROPIC_DEFAULT_*_MODEL` environment variables to specific Bedrock model IDs, for example `ANTHROPIC_DEFAULT_SONNET_MODEL='us.anthropic.claude-sonnet-4-6'`, and it decides what an alias such as `sonnet` resolves to. Hiding older versions is an optional extra that affects what the picker displays.